Priya runs operations software for a freight company and has been asked to sketch how several AI agents should split the work of planning shipments. Before drawing boxes, she wants to know what basic choices exist for making them cooperate.

Anthropic's guide "Building Effective AI Agents," in its chapter on common architecture patterns, narrows this to two fundamental coordination concepts: centralized architectures and decentralized architectures. In a centralized design, one supervisor agent hands tasks to specialized agents. In a decentralized design, autonomous agents talk to each other directly as peers. The guide says each of the two addresses different coordination challenges and suits different use cases, so Priya's first step is to decide whether her shipping problem calls for one agent in charge or for agents that work things out among themselves.